The PubMed connector, which gives Claude access to biomedical research articles and clinical studies, is free for all Claude users. The database behind it costs nothing to use either: PubMed is a free public resource provided by the U.S. National Library of Medicine.